**I assumed the Epiq Discover plugin for Claude was read-only, basically search and fetch. Is that all it does with documents?**

No, it goes beyond reading. The Epiq Discover tools in the Claude marketplace do retrieve documents from the eDiscovery platform, as metadata, text or markup, and they can return a document's history. They also cover tagging and coding, management of coding forms, promotion to review, summarization, and Bates-numbered productions. Productions carry a safeguard: `create_production` is one of the destructive tools and requires human approval. All of these calls run as the authenticated user, with results scoped to that user's permissions.